Thirteen Claude models can operate an application-run browser on one of the Amazon Bedrock platforms. Grouped by family, they are Claude Fable 5.2, 5.1, and 5; Claude Mythos 5.2 and 5.1; Claude Opus 5.6, 5.5, 5, and 4.8; Claude Sonnet 5.6, 5.5, and 5; and Claude Haiku 5.5. This is the model set for the browser use tool (`browser_toolset_20260801`) on Amazon Bedrock (bedrock-runtime), where the tool is available through the Messages API.